Late one evening, a wedding photographer reads a long message thread from a couple asking about dates. He cannot tell how serious they are, and he wants an answer that sounds like him along with some idea of what to do afterward.

He can copy the thread and paste it into Claude with the Instagram plugin added from the Claude marketplace. For a pasted conversation, the plugin offers three things: a reply drafted in his voice, a quick read of the lead (the prospective client, here the couple), and a suggested next step. Pasting is one of two ways to use the plugin. The other is to sign in with Instagram, see conversations and comments from Claude, and send approved replies.